**The project folder is dimmed under Recent**

A project imported into Claude Desktop on third-party (3P) has a folder that Claude can't yet read in Chat, and that folder appears dimmed and unselectable in the **Recent** list. You reach the list from the project's page by clicking **Add** beside **Folder**, then **Choose a folder** if that entry appears. The dimmed entry is still useful, because the folder's path is printed below its name. Write the path down, browse to it through **Choose a different folder**, and select the folder there. Claude then reads its files once you begin a new conversation in that project.